**Re-run failures: the steps**

The re-run-failures technique on Claude Platform requires outputs you can check with tests or a verifier. Run every task at `low` effort, check the results, and send only the failed tasks through again at `high` effort. In Anthropic's internal tests this cost about 40% less than running everything at `high`, with the same pass rate. The result is directional, so confirm it on your own tasks.